**`allowed-tools` and plugin reach**

`allowed-tools` in a Markdown file's frontmatter pre-approves tools. In the Claude Enterprise Plugins API, it is one of the conditions for the `privileged` value of `reach`, the field that summarizes how far a plugin version reaches. The file may be a skill, a command, or any other Markdown file in the version. Two cases are exempt: an empty value, and a value that lists one or more of `AskUserQuestion`, `TodoWrite`, and `ToolSearch` with nothing else.